In travel search, end customers describe a trip in their own words and receive hotels or flights from the developer's inventory. Claude Platform lists the typical version as non-promptable, one of its two classifications for offerings (promptable is the other), and gives limited output as the reason. Free wording on the input side does not change the result, because what comes back is confined to that inventory. A travel product that works differently is classified by what its own end customers can do.